A fitness-coaching app lets Claude summarize older chat while the user keeps talking. Two other routines are active as well: a cleanup job that rewrites earlier messages to shorten them, and a size check that asks for a summary whenever the chat is large. The developer wonders whether these can run during the wait.

Neither should. In background compaction, the Claude Platform beta (header `compact-2026-09-04`, select models) that produces a summary alongside a live conversation, three rules apply while the compaction request is in flight:

1. Continue the conversation on the full history, appending each new turn at the end.
2. Leave every message already in the history unedited.
3. Hold back any further compaction request until the pending one has either been swapped in or failed.

The cleanup job therefore has to pause, and the size check needs to skip while a request is pending.